**Tutorial: feeding an admin dashboard from the TypeScript SDK**

This walkthrough gathers data for a small dashboard showing the members and rate limits of a Claude organization. It uses the Claude Admin API through the TypeScript SDK, where releases from August 26, 2026 on offer it under `client.beta.organization`. The default client reads an Admin API key (`sk-ant-admin...`) from `ANTHROPIC_API_KEY`.

**Step 1: collect the members.** Parameters go in an object, and `for await` auto-pages: it keeps requesting pages until all results have been delivered.

```typescript
const members = [];
for await (const user of client.beta.organization.users.list({ limit: 10 })) {
  members.push(user);
}
```

**Step 2: translate the sub-resource names.** The REST paths and the Python SDK use underscores, but TypeScript spells multi-word sub-resources in camelCase.

| Python spelling | TypeScript spelling |
| --- | --- |
| `api_keys` | `apiKeys` |
| `rate_limits` | `rateLimits` |
| `service_accounts` | `serviceAccounts` |
| `external_keys` | `externalKeys` |

A panel for service accounts would need a different credential, since those endpoints reject API keys and require an `org:admin` OAuth token.

**Step 3: page the rate limits too.** A rate-limit report can look like a single document, yet both rate-limit lists, the organization's (`rate_limits`) and the per-workspace one (`workspaces.rate_limits`), support pagination. The dashboard should read them in the same way as the members:

```typescript
const limits = [];
for await (const entry of client.beta.organization.rateLimits.list()) {
  limits.push(entry);
}
```

Code that assumes the first response contains every rate limit may leave entries out of the panel.